Events for a solar installer's quote-drafting agent pass through a small gateway that parses each JSON payload and writes it out again before handing it to the Java backend. The developer is about to feed that rewritten text into verification.

For Claude Managed Agents webhooks, which are event notifications sent to your server, that is the wrong input. The beta method `client.beta().webhooks().unwrap(...)` in the Anthropic Java SDK checks the signature and timestamp and parses the event, or throws `AnthropicWebhookException`. The value given to `UnwrapWebhookParams.builder().body(rawBody)` must be the request body as it was received, and a re-serialized version does not qualify.

```java
var webhookEvent = client.beta().webhooks().unwrap(UnwrapWebhookParams.builder()
    .body(rawBody) // as received, not re-serialized
    .headers(Headers.builder().putAll(requestHeaders).build())
    .build());
```

The fix is to have the gateway forward the original body untouched. Since `unwrap` returns the parsed event, the gateway's own parsing step is unnecessary for this route.